`YUVRawDataI420` is the type in which raw video frames arrive from the Zoom Meeting SDK for Linux. The Linux guide in the Zoom plugin for Claude describes the format as YUV420 (I420), contiguous planar data with no strides. The Y plane is width × height bytes, while the U and V planes are each (width/2) × (height/2) bytes.

```cpp
int width = data->GetStreamWidth();
int height = data->GetStreamHeight();

outputFile.write(data->GetYBuffer(), width * height);
outputFile.write(data->GetUBuffer(), (width / 2) * (height / 2));
outputFile.write(data->GetVBuffer(), (width / 2) * (height / 2));
```